**TRES Finance Plugin: connection and telemetry**

The TRES Finance Plugin for Claude Code connects to an MCP (Model Context Protocol) server that is hosted for TRES Finance at ai.tres.finance. Its listing in the Claude plugin marketplace states that the plugin collects no usage telemetry. The same listing points to a privacy policy, which is published at https://tres.finance/privacy-policy/.